**Q: There's a synced plugin in my Claude Code setup that I never use. I tried to switch it off and Claude Code refused. Can't I disable any plugin I like?**

Not every plugin. If your organization requires a synced plugin, you can't disable it in Claude Code. Claude Code reports this with the following message, where `<name>` is the plugin's name:

```text
Plugin "<name>@synced" is required by your organization and can't be disabled here
```

The `@synced` part identifies it as a synced plugin, and the rest of the message gives the reason: your organization requires it.